Some requests to Anthropic's Compliance API call for something other than an API key. Reading a flagged message takes an access token for flagged messages, and calls on Claude Models on Google Cloud (Anthropic managed) or Claude Platform on AWS take that platform's credentials. Separately, a key that is valid may have no log available to it at the transparency log endpoints. Each of these situations can surface as the same error: a 404 `not_found_error` whose entire message is `Not found`.